Three search tools and 21 tools prefixed with `get_` add up to the 24 tools in one fundraising plugin listed in the Claude marketplace. The names in the search group are `search_campaigns`, `search_designations` and `search_subaccounts`, and every other tool name starts with `get_`. The plugin offering this set is Fundraise Up for Organizations.